**`inferenceBedrockBearerToken` with Bedrock Mantle**

`inferenceBedrockBearerToken` is the managed-configuration key that carries the bearer token when Claude Desktop on 3P (Claude Desktop set up for third-party inference) uses Amazon Bedrock Mantle, Bedrock's Anthropic-native API surface. The value is a long-lived token distributed in the managed profile. This approach suits any Mantle deployment, and it requires no preparation on individual devices: placing the token in the managed configuration is enough.